User Management is the custom role admin permission that controls the Members page in organization settings on Claude Enterprise plans. Both of its levels, View and Manage, let a member with the "Custom" role open the page. The levels differ in what is possible there. At View, the Members page is read-only, and adding, editing, or removing members is unavailable.